**Getting an MCP webhook subscription that doesn't expire**

Only a client that explicitly asks for an unlimited lifetime can receive one, and even then the MCP server may decline. In SEP-3415, the MCP Events Extension proposal created 2026-10-05, the request is `ttlMs: null` on `events/subscribe`. An unwilling server replies with a finite expiry, which the client handles like any other grant. A willing server replies with `refreshBefore: null`, a value it MUST NOT send otherwise. The subscription then ends only through `events/unsubscribe` or server-initiated termination.